**Can one wrapper send both `resumption` and `fallback_credit_token`, just to be safe?**

*I figured turning on everything gives the best odds of a discount.*

It can't. On the Claude Messages API, a request that turns on `resumption` (Resumable Messages) isn't allowed to send `fallback_credit_token`. You also wouldn't have a token to send from such a request: its refusals return `null` for both `fallback_credit_token` and `fallback_has_prefill_claim`.

Have your wrapper branch instead. For requests that use Resumable Messages, retry on another model through that feature, where the resumption token gives the same credit. For requests without `resumption`, use the fallback credit beta (`fallback-credit-2026-07-01`) and pass the refusal's token on your retry.